Code with Claude was announced with a livestream for each of its three city events. Anthropic said that the San Francisco event on May 6, the London event on May 19 and the Tokyo event on June 10 would all be streamed live, so that people could watch from anywhere. Viewers had to register for access, and Anthropic said it would send details closer to the event.